# A conversation about who waits for whom in tool use

*Two developers discuss tool features that Claude Platform released on December 9, 2026.*

**Priya:** My report-building tool is slow, and the conversation stalls until it returns. I'm on the Messages API.

**Tom:** Async tools address that. You answer the call immediately with a `tool_result` block whose `status` is `"running"`. Claude goes on working, and you send the real result when the report is done.

**Priya:** Does every model handle it?

**Tom:** No, support depends on the platform and the model. On the Claude API, your code can read the model's `capabilities.async_tools.supported` value from the Models API.

**Priya:** And if Claude runs out of things to do first?

**Tom:** That launch added a wait tool. You declare it in `tools`, and a supporting model calls it when it has nothing else to do or say until a result arrives. The types are in the latest version of the SDK.

**Priya:** Our other product runs on Claude Managed Agents.

**Tom:** There the feature launched in beta, and it's a session setting. Set `async_tools` to `{"type": "enabled"}` when you create the session. The agent keeps working and can respond to your messages while its tool calls run. It changes how your client answers tool calls, so plan for client changes.

**Priya:** One custom tool there issues refunds. I want to see every call first.

**Tom:** That's a permission policy, which is a separate feature. `always_ask` lets you approve each call yourself, while `auto` has the server check each one. Either way, your application runs only the calls that are allowed.